**Q: Do the PR Review Toolkit agents need steering, and where can I see them listed?**

According to the notes in the plugin's `/pr-review-toolkit:review-pr` command, the review agents run autonomously and return detailed reports. Those notes describe the results as actionable because they carry specific file:line references, meaning a file name and line number for a finding. The notes also state that the agents use models appropriate to their complexity, and that all of the agents are available in the `/agents` list.